Claude Fable 5.2's costs on Anthropic's SWE-bench Pro subset are estimates. Anthropic prices these runs the way a customer's organization is metered, treating prior prompt as a cache read and new tokens as a 5-minute cache write. For Fable 5.2, that metering was applied to each attempt's token totals and not to each request separately. The model had a single run at `low` effort and a single run at `high`, which is its default effort on the Messages API.